Fatima, an IT lead preparing a Claude Code rollout on Amazon Bedrock, wants none of her developers' prompts or responses kept. She figured that leaving retention switched off in AWS would settle the matter.

Zero data retention takes two actions, and both are required. Claude Opus 5.6, the default Opus model where the AWS region offers it, runs only in a mode that retains prompts and responses unless Anthropic or AWS has confirmed the account.

First, Fatima gets a confirmation: her organization stays on Claude Opus 5.5 until its AWS or Anthropic account team confirms the account. She also asks that team to confirm that zero data retention is in effect for Opus 5.5 and for any other model the sessions use. Second, she pins Opus 5.5 for her users by setting `ANTHROPIC_DEFAULT_OPUS_MODEL` in managed settings to an ID such as `us.anthropic.claude-opus-5-5`. On Mantle, the `us.` prefix is omitted.